**Withdrawing access from Claude while keeping its history**

Access that Claude has in Slack can be taken away without touching its memory, routines, or transcripts, and Claude continues to reply afterward, lacking only that access. In Claude Tag, an Owner or a Claude Tag admin does this through bundles. Taking a place off a bundle's **Where it applies** list ends the binding for that place. Deleting the whole bundle goes further and erases its credentials in every place it was applied.